# Grading RAG answers with an LLM judge

Retrieval augmented generation (RAG) supplies Claude with documents from a knowledge base before it answers a query. Retrieval metrics describe the search step alone, so the Claude Cookbook RAG guide, a Python notebook published July 2, 2024, adds an end-to-end evaluation of the final answer. A second model, the judge, compares the pipeline's output, called the Generated Answer, with a reference, called the Correct Answer. In the recorded run, Claude 3 Haiku generated the answers and Claude 3.5 Sonnet judged them.

The judge replies in XML with an explanation and a verdict of `true` or `false`:

```xml
<content>
<explanation>The Generated Answer is correct. ...</explanation>
<is_correct>true</is_correct>
</content>
```

Two patterns appeared in the verdicts that Claude 3.5 Sonnet gave on the Level 2 (Summary Indexing) run.

Additional material did no harm when it agreed with the reference. One question concerned embeddings providers. The Generated Answer named Voyage AI as Anthropic's recommendation and then described Voyage AI's models in more detail than the Correct Answer did. The judge noted that nothing contradicted the reference and that the core substance matched, and it returned `true`.

Missing a key point, by contrast, cost the whole question. For a question about two advantages of Claude for Sheets, the Generated Answer matched parallel evaluation but replaced the second advantage, which was office tasks such as survey analysis and online data processing, with remarks about an integrated workflow. Claude 3.5 Sonnet called the answer partially correct in its explanation and still returned `<is_correct>false</is_correct>`.

The verdict field has only two values, so the scheme offers no half credit. The explanation is the place where a near miss can be told apart from a wholly wrong answer.